# Lecture notes: file checks in Inference hooks (beta)

Inference hooks, a Claude Enterprise feature, ask an organization's AI security server to allow or deny content before Claude acts on it. File checks extend this to uploads.

**1. Timing and reach.** A file check runs on Anthropic's servers and fires the `file` event before the file is stored. The feature is in beta, and its coverage is partial: only some uploads on claude.ai are checked.

**2. The switch.** The `file` event fires in organizations that have **Check files** on. The other two events use other settings. `prompt` requires **Check prompts and tool calls**, which is on by default, and `tool_call` requires that setting together with **Validate tool calls**.

**3. What the server is sent.** The payload for a check is called a frame. A file frame describes the file through its metadata and sensitivity labels. The whole file is included only after an Owner turns on **Send file content**.

**4. Contrast with the other frames.** Prompt and tool call frames show message text, tool calls with their results, and text extracted from attachments. Raw file bytes, raw image bytes and system prompts are always absent from them. A server that has to examine a complete file can therefore get it only through a file frame, and only with **Send file content** on.

**5. Afterward.** The check holds on to no copy of the file or its frame after the verdict. Its own records omit the file name, the labels and the content. If the server refuses the upload, the file is not stored.